Outputs of the baseline run, in which the current Claude API setup is run twice side by side on the same tasks, feed three parts of a measured latency search (many latency changes weighed on an eval). The noise figures, in seconds and in quality, fill in the numbers of the decision rules. The run also feeds the prices for the plan. Its third use is the eval check, a step that comes before every search.